**Q: I added a field to my Claude Code `marketplace.json` and nothing changed, but there was no error either. Wouldn't a misspelled key get rejected?**

It wouldn't. Claude Code ignores keys it doesn't recognize in `marketplace.json`, both at the top level and inside plugin entries, so a misspelled key loads silently. If you typed `descripton` instead of `description`, for example, the marketplace would still load and the value would be ignored. To catch this, run the validator, replacing `<path>` with the path to check:

```
claude plugin validate <path>
```

The command reports each unknown key as a warning, so read the warnings in its output to find the misspelled field.